The `calculator` tool in the Claude Cookbook "Tool evaluation" notebook (September 10, 2025) ships with two blank descriptions. Its top-level `description` is an empty string, and so is the `description` of its `expression` parameter. Comments in the Python code label the first "An unhelpful tool description" and the second "An unhelpful schema description."

```python
calculator_tool = {
    "name": "calculator",
    "description": "",  # An unhelpful tool description.
    "input_schema": {
        "type": "object",
        "properties": {
            "expression": {
                "type": "string",
                "description": "",  # An unhelpful schema description.
            }
        },
        "required": ["expression"],
    },
}
```